A team that already works in React, Vue, Svelte, Preact, Solid or plain JavaScript can keep that choice when it builds an interactive chat interface for a Model Context Protocol (MCP) server. No framework is mandatory for MCP Apps, because everything rests on standard web primitives. To see recommended patterns, the team can open the matching optional starter in the examples directory of modelcontextprotocol/ext-apps: `basic-server-react`, `basic-server-vue`, `basic-server-svelte`, `basic-server-preact`, `basic-server-solid` or `basic-server-vanillajs`.